**`ant beta:sessions list` with `--transform` and `--format jsonl`**

This `ant` CLI invocation lists Claude Managed Agents sessions in JSONL format:

```sh
ant beta:sessions list --transform '{id,title,status,created_at}' --format jsonl
```

The `--transform` expression selects four fields from each session: its ID, its title, its status and its creation time. `--format jsonl` sets the output format. The underlying session list operation is paginated, in contrast to a fetch, which returns a single session by ID.